Before accepting any proposed rewording, Akiko, an AI governance lawyer at an insurer, wants to be sure the edits are drafted against the real policy text and not against a digest of it.

The policy-monitor skill in Anthropic's claude-for-legal repository (ai-governance-legal plugin) addresses this directly. Its configuration file, `~/.claude/plugins/config/claude-for-legal/ai-governance-legal/CLAUDE.md`, contains the company's AI policy commitments, but those are only a summary. The skill tells Claude to read the actual AI or acceptable use policy document as well, and the reason it gives is that "the actual document is authoritative for suggesting edits." Claude finds the document through the path recorded in the config's `## Outputs` section, under **AI policy document**. Akiko's part is to make sure that this entry points to the company's real policy file.